`initial_events` seeds a new Claude Managed Agents session with its first events. The session creation endpoint began accepting it on July 22, 2026:

```
POST /v1/sessions
```

The list holds at most 50 events, of the types `user.message` and `user.define_outcome`. When it contains at least one event, the agent loop starts during that same call, which removes the need to follow up with a send-events request before work begins.